**Q: Our tests reject some valid Claude Managed Agents grants: `aud` arrives as an array, and `iat` is sometimes slightly ahead of our clock. What are the actual rules?**

For workload authorization grants (beta, available by request), `aud` must be exactly your authorization server's issuer URL, given either as a string or as the only item in an array. So `["https://auth.example.com"]` passes if that's your issuer, while an array with additional entries does not.

For time, the current moment must fall between `nbf` and `exp`. If your server also checks `iat`, the signing time, allow a few seconds of clock skew.

Add a replay check as well: `jti` is the grant's unique ID, and you must confirm you haven't already accepted a grant carrying the same value.